**Does text from another Claude Code session count toward usage?**

It does, in the same way as a prompt you enter yourself, from the point it is delivered to the receiving Claude. That Claude can usually respond, but not in certain cases involving other machines and cloud sessions, nor where messages are refused or the sending tool was removed. The tool used for the response is `SendMessage`, and the feature is Claude Code's cross-session messaging, available from v2.1.224 on macOS and Linux and v2.1.234 on native Windows.